Stacked bars on a freight broker's analytics page used to split each quote email's input and output tokens into sub-categories. Since the team began testing `claude-opus-5-6` with the OpenAI Python SDK, the totals plot correctly but the segments are missing, and the developer suspects a parsing bug.

Nothing is broken in the parser. The OpenAI SDK compatibility layer, through which an official OpenAI SDK reaches the Claude API at `https://api.anthropic.com/v1/`, supplies no fine-grained token breakdown. Both `usage.prompt_tokens_details` and `usage.completion_tokens_details` are always empty.

For these calls the chart should plot the fully supported counts:

```python
def token_bars(response):  # result of client.chat.completions.create(...)
    usage = response.usage
    return usage.prompt_tokens, usage.completion_tokens, usage.total_tokens
```

Any code that reaches inside the two details fields needs to be skipped for Claude traffic. Anthropic intends the layer chiefly for comparing model capabilities and recommends the native Claude API for the full feature set, including prompt caching and thinking.